The docx skill in the resume-generator demo (anthropics/claude-agent-sdk-demos) lists four location methods for finding changes in a .docx file's XML during redlining. Claude can use section or heading numbers such as "Section 3.2" or "Article IV", paragraph identifiers if the paragraphs are numbered, grep patterns built on unique surrounding text, or document structure such as "first paragraph" or "signature block". The skill also gives a warning in capitals: "DO NOT use markdown line numbers", because they don't map to the XML structure.